**Building a union member that has no data in Go SDK v2**

To build a user interrupt event for beta Managed Agents with the Claude Go SDK v2, point the union field at an empty struct:

```go
event := anthropic.BetaManagedAgentsEventParamsUnion{
	OfUserInterrupt: &anthropic.BetaManagedAgentsUserInterruptEventParams{},
}
```

This form takes over from `BetaManagedAgentsEventParamsOfUserInterrupt`. Its sole argument was the type, which became a constant in the release for API version `2026-10-21`, so the constructor was deleted. Three others went for the same reason and are replaced by the same pointer pattern: `BetaOutputBehaviorParamOfCreateNew`, `BetaManagedAgentsCredentialNetworkingParamsOfUnrestricted`, and `BetaManagedAgentsMultiagentRosterEntryParamsOfBetaManagedAgentsMultiagentSelfs`.